**Which model Claude Desktop v2.2553.13 added**

The Claude Desktop release dated 2026-09-21, numbered v2.2553.13 and shipped with Claude Code 2.1.280, had a single general change, and it was support for a model. Anyone checking which desktop version introduced that model's support can use this version number as the reference point. The model it added was Claude Opus 5.5.